**Q: I'm new to security work. My understanding is that a lone alert doesn't tell you much, and that's the gap Anthropic's CLUE Triage tries to fill. Do I have that right?**

You do. Alerts arrive as isolated signals: a failed login attempt, an unusual API call, a configuration change. Anthropic's view is that without context these events are just noise. CLUE Triage, the first-pass alert triage component of Anthropic's CLUE (Claude Looks Up Evidence) platform, has Claude enrich each alert with context such as who the user is, what they were working on, and whether the activity matches patterns from their team. With that added, clear signals emerge. Jackie Bow, technical lead of the team that built CLUE, says, "That internal context is the missing piece that really helps alerts be contextualized for your environment."